**I'm new to plugins and just found AncestralFire in the Claude marketplace. What do I actually click, and what should I type first?**

AncestralFire's listing lays out a short sequence. First press Add, and after that press Connect. Once both are done, open a new chat with Claude. For the opening message, the listing suggests two options: ask about a grandparent, or ask "Who's in my family?" AncestralFire is a plugin for genealogy and family history, and its listing says you can start free in chat by naming 1–2 grandparents, with no external accounts needed.